Half off both input and output is the discount that Claude Platform gives to Batch API requests. For a model whose base rates are $10 per million tokens of input and $50 per million tokens of output, batching brings the rates to $5 and $25. Those base rates belong to Claude Fable 5.1, the legacy Fable model with the Claude API ID `claude-fable-5-1`.